Owen builds a tool for an events company where planners ask Claude about a venue's floor plan. The plan is a large JPEG kept on a company server, and it goes into dozens of requests a day. Encoding and sending it again each time feels wasteful.

The Files API fits an image that is large or appears in many requests. It stores the uploaded file and returns a file ID, a short string that names the stored file. Owen uploads the plan once in Python, opening it with `"rb"` and passing the file name, the open file and the format through his API `client`:

```python
with open("floor-plan.jpg", "rb") as f:
    uploaded = client.files.upload(
        file=("floor-plan.jpg", f, "image/jpeg"),
    )
```

The ID is then available as `uploaded.id`, which later Claude API requests send in place of the image.